Asn-Gly is by far the most labile deamidation motif and Asp-Gly the most labile isomerisation motif in the chemical-liability ranking given by the binder-gauntlet thresholds reference, though rates depend on local flexibility and exposure. The ranking rests on antibody forced-degradation data from Lu et al. (mAbs 2019), who tested 131 antibodies carrying clinical-stage variable regions at low and high pH, and on Sydow et al. (PLoS One 2014).